**Q: I'm our Claude Tag admin, but a colleague runs Snowflake. How do I get a connector credential from them?**

You have two options when someone else administers a service. You can send that person a setup link, or you can ask them to create a service account for the agent and pass you the credential through your secrets channel. This message works as a template; fill in the bracketed parts:

```text
Please create a service account in [service] for our Claude agent, scoped to [read-only / the specific project], and send me the credential through [your secrets channel]. It will be used by an org-managed agent, with the credential injected at a network proxy outside the agent's sandbox. Details: https://claude.com/docs/claude-tag/admins/add-connections
```

For a data warehouse like Snowflake, read access is the recommended scope.